**Q: I've built computer use agents before. I take it the browser-use-demo quickstart uses the recommended client-side downscaling to get coordinates right?**

It takes a different approach. The browser tool in `browser_use_demo/tools/browser.py`, in the anthropics/claude-quickstarts repository, uses fixed 1920x1080 dimensions with empirical coordinate correction. On 1/18/26 a clarifying comment was added to the tool's `options` property to explain exactly that. The same comment sends users to the "Handle coordinate scaling" section of the computer use documentation, which covers the recommended client-side downscaling approach. The changelog entry for 1/18/26 describes only the added comment.